`allowed_invite_domains` and `discoverable_domains` are two `string_list` settings in the Compliance API response for `GET /v1/compliance/organizations/{organization_id}/settings`. The first lists the email domains allowed for invitations, and Claude Team and Enterprise label it "Allowed email domains". Some Claude Console organizations can also invite people from domains outside that list. The second lists the email domains whose users can find the organization and then join or ask to join; admins see it as "Discoverable" in the list of domains.